**What Claude Code's advisor receives and who times it**

The advisor tool in Claude Code, a deprecated feature for consulting a second model, works in a fixed way: the advisor always receives the full conversation, including every tool call and result, and Claude controls when the calls happen. Users who want more control or a different configuration should compare two alternatives. Subagents with `model` set run the chosen model for an entire delegated subtask, and `opusplan` uses the stronger model during plan mode before switching to Sonnet for execution.